**Model version pinning for Claude Code on Microsoft Foundry**

Pinning model versions means tying Claude Code's model aliases, the short names such as `sonnet` and `opus`, to specific deployments in your Microsoft Foundry resource. Every deployment of Claude Code on Foundry should be pinned. An unpinned alias resolves to Claude Code's built-in default for Microsoft Foundry. That default can lag behind the newest model release, and it may not yet be available in your account. To pin, set the matching variable, such as `ANTHROPIC_DEFAULT_OPUS_MODEL` for an Opus model, to the name of your deployment.